An app that answers questions about tractor manuals through the Claude API has two kinds of slow request. Short questions occasionally stall for no visible reason, and full teardown walkthroughs are slow every time. The developer wonders whether racing a duplicate would help both.

A hedged request starts a second attempt at a deadline and keeps the first to finish. It is expected to help mainly where slowness comes from stalls or sampling variance, which describes the short questions. A walkthrough is slow because it is long, so its second attempt is long too.

Cost matters as well. Every task that reaches the deadline pays for an extra attempt, less if the slower one is cancelled, so the added spend grows with the share of tasks that get that far. The developer should first find out why the slow tasks are slow, and hedge only operations that are safe to run twice.